A new hire at a board-game publisher is asked to prototype a rulebook-formatting agent on a server that the company runs itself. She looks for a sign-up button for self-hosted Claude Managed Agents and wonders whether she has missed one.

Access to self-hosted Claude Managed Agents has to be granted. The way to request it is to contact the company's Anthropic account team.

First, though, she should find out whether the publisher already has it, because a Claude Console organization can hold that access. If she belongs to such an organization, she signs in to the Claude Console at `https://platform.claude.com` and switches to that organization. If no organization of hers has access, the request goes to the account team.